**Q: Our plugin marketplace lives on one host, but the credential script fetches its token from a different server that sits behind another proxy. Won't Claude Desktop work out the right proxy for that call too?**

It won't. Claude Desktop on 3P resolves the proxy for the marketplace's host and passes the result to the marketplace's `credentialHelper` script as `HTTPS_PROXY` and `HTTP_PROXY`, unless the environment that starts Claude Desktop already sets proxy variables. Those same variables then apply to every host the script calls, including the server that issues your token.

When the token server needs a different proxy from the marketplace's host, set that proxy inside the script itself, so the token request doesn't use the value chosen for the marketplace.